"Build a Scheduled Repository Reviewer" is a Claude Cookbooks recipe that serves as the counterpart of "Unblocking code review with the Claude Agent SDK". In it, one read-only agent reviews a whole repository on a schedule. The other recipe differs on each point: it uses a team of agents, it reviews each pull request, and it writes fixes.